**I assumed spend limits in the Claude API only run month to month, like a billing cycle. Is that right?**

No, monthly is only one of three choices. The Claude API's beta Spend Limits API describes the period of a spend limit with the type `BetaSpendLimitPeriod`, which takes exactly one of these string values:

```
"daily"
"weekly"
"monthly"
```

A spend limit can therefore apply per day, per week or per month. The values are lowercase strings, written exactly as shown, and `BetaSpendLimitPeriod` has no other options.